**Migrating off the structured outputs beta**

To request schema-following JSON from the Claude API with no beta header, place the schema in `output_config.format`. Integrations written for the beta put it somewhere else, and they get a 400 error if they keep doing so without the header `structured-outputs-2025-11-13`. The field that triggers this error is `output_format`. Adding the header keeps it working, but since the field is deprecated, moving the schema is the recommended fix.